A Slack workspace can be connected by an organization in two ways, on its own or through its Slack Enterprise Grid, and the Claude API describes both with one object type. That object shows the Claude Tag settings the workspace stores, and with `include_inherited` it shows the settings that apply there instead. Its name is `BetaClaudeTagSlackWorkspace`, and the beta Update Slack Workspace endpoint, `POST /v1/organizations/claude_tag/slack_workspaces/{id}`, responds with it.